**Worked example: two sessions with unexpected spawn reasons**

A platform engineer operates a Claude Code self-hosted environment, which is in public beta on Team and Enterprise plans. Two orchestrator replicas on Claude Code v2.1.318, the minimum version for `CLAUDE_RUNNER_SPAWN_REASON`, run a `spawn-runner` hook that starts on-demand runners.

Her first search uses the `session_...` ID, which is the wrong key. The orchestrator log is searched by `CLAUDE_RUNNER_SESSION_UUID`, across every replica. With placeholder file names for her saved logs, the search is:

```bash
grep 'session=' replica-1.log replica-2.log | grep '<session-uuid>'
```

Two line types show the spawn reason after `reason=`, or `reason=-` when it was unset. `[runner:orchestrator] ok session=` records a hook that exited 0, and `[runner:orchestrator] nack session=` records a failed spawn request being reported to Anthropic.

**Session A.** Its earliest match is an `ok session=` line with `reason=runner_lost`, and `session_created` never appears. Although `session_created` labels the first spawn request for a new session, the first request that a hook sees can carry `runner_lost` when a fixed-fleet or standby runner held the session beforehand. Since `runner_lost` means that runner stopped reporting, deregistered, or was deleted, she looks for what stopped it and finds her own scale-down.

**Session B.** An `ok session=` line with `reason=session_created` is followed by another with `reason=runner_reported_failure`. The hook succeeded the first time, and the runner it started then reported that the session failed on it. She opens that previous runner's log and finds a failure during checkout. A wider search shows the same value on many sessions, so she checks the image and the repository setup.